**Q: I acked an alert, it recovered, and later it tripped again. My earlier ack should still apply under the On-Call Kit, shouldn't it?**

It doesn't. The `ONCALL.md` policy in Anthropic's On-Call Kit names this case "re-fire after ack": the signal cleared and then tripped again. The policy treats it as a new paging decision with its own new entry in `paging-log.md`, the repo's log file for paging, because "the old ack doesn't cover a new firing."

This differs from an acknowledged incident whose page condition never cleared. In that case the policy forbids Claude from re-paging on its own and allows a single in-thread nudge after a period of silence. What makes a re-fire different is that the signal cleared in between.